**True or false: five billing assumptions about the Claude API**

**1. "If the code execution tool is never called, it cannot cost anything."** False. When code execution is billed by time, meaning the request has neither `web_search_20260209` (or later) nor `web_fetch_20260209` (or later), attaching files triggers billing on its own. The files are preloaded onto the container whether or not the tool runs.

**2. "A ten-second script is billed as ten seconds."** False. Time-billed code execution has a minimum of 5 minutes, and this time is tracked separately from token usage.

**3. "A small team may pay nothing for execution time."** True. Each organization gets 1,550 hours free per month, and only the excess is charged, at $0.05 USD per hour, per container. Token costs still apply.

**4. "On Claude Haiku 5.5, a mostly cached prompt avoids the long-prompt prices."** False. Claude Haiku 5.5 charges higher prices for prompts over 100,000 tokens, and that length includes cache reads and cache writes. A request with 95,000 tokens read from cache and 10,000 new tokens has a 105,000-token prompt and pays the higher prices.

**5. "Once a Claude Haiku 5.5 conversation passes 100,000 tokens, its earlier turns are repriced."** False. Each request is priced by itself. Requests already billed keep their original prices, and only those whose own prompt is over the threshold pay more.